**Backwards-compatible not-found handling in MCP clients**

An MCP client that requests a resource, meaning server-provided context data addressed by URI, can learn that it doesn't exist through either of two JSON-RPC error codes. Servers following the 2026-07-28 Model Context Protocol specification have to send `-32602`. Earlier versions of the protocol signaled the same condition with a different number, so the specification recommends (SHOULD) that clients recognize the older code too. That older code is `-32002`.